"Why does the type checker say these fields don't exist when they're in the sample code?" asks a front-end engineer who has just added an Anthropic example app to his team's workspace.

The app is the road trip planner quickstart in anthropics/claude-quickstarts, and its debugging guide covers this case. If `tsc` rejects `event_deltas`, `injection_location`, or the `lib/sessions/accumulate` import, the installed SDK predates the 2026-07-01 Managed Agents update.

Two of those names belong to features the app demonstrates. `event_deltas` asks a Claude Managed Agents session's event stream for live previews, such as the reply token by token. `injection_location` is the field on a vault credential that sets where in a request the key goes, such as a header or the JSON body. The fix is to upgrade `@anthropic-ai/sdk` to a version that includes the update.